A contributor proposing a change to the Claude Cookbooks is prompted to describe the change, classify it, go through a cookbook checklist where that applies, report on testing, and add any further context. These prompts correspond to five headings:

```markdown
## Description
## Type of Change
## Cookbook Checklist (if applicable)
## Testing
## Additional Context
```

The five headings make up the pull request template of the GitHub repository anthropics/claude-cookbooks, stored at `.github/pull_request_template.md`.